**Q: We get paged at 3am and spend the first twenty minutes just working out whether the alert means anything. Is there a Claude product that can do that first pass?**

Claude Tag fits this. It is the Claude you add to a team channel and address as @Claude, and it can triage on-call alerts and diagnose incidents. When a paging alert arrives, the on-call engineer's first job is to find out whether it is real and what changed, which normally means reading dashboards, logs and recent deploys, sometimes from a phone at night. Claude Tag takes on that investigation and posts what broke, why it broke and a proposed fix in the alert's thread. It needs to be added to your on-call channel with monitoring, paging and the code host connected.